**Diagnosing a tool call that is not at position zero**

*What happens.* A Python script on the Anthropic SDK asks `claude-opus-5-6` to book a meeting. It prints `stop_reason: tool_use`, yet `response.content[0]` turns out to be a text block instead of the tool call.

```python
import anthropic

client = anthropic.Anthropic()  # reads ANTHROPIC_API_KEY from the environment

tools = [{
    "name": "create_calendar_event",
    "description": "Create a calendar event with attendees and optional recurrence.",
    "input_schema": {
        "type": "object",
        "properties": {
            "title": {"type": "string"},
            "start": {"type": "string", "format": "date-time"},
            "end": {"type": "string", "format": "date-time"},
        },
        "required": ["title", "start", "end"],
    },
}]

response = client.messages.create(
    model="claude-opus-5-6",
    max_tokens=1024,
    tools=tools,
    tool_choice={"type": "auto", "disable_parallel_tool_use": True},
    messages=[{"role": "user", "content": "Book a 45-minute planning meeting on Monday, March 30, 2026 at 2pm."}],
)
print(f"stop_reason: {response.stop_reason}")
tool_use = response.content[0]  # the faulty assumption
```

*What is not wrong.* The client setup needs no change: `anthropic.Anthropic()` takes its key from the `ANTHROPIC_API_KEY` environment variable. The request is also correctly formed. A `stop_reason` of `tool_use` indicates that Claude determined a call was needed and that the content array includes a `tool_use` block.

*Cause.* A response might place one or more text blocks ahead of the `tool_use` block. The content array holds the tool call alongside any text, so the call's index cannot be taken for granted.

*Fix.* Select the block by its `type`:

```python
tool_use = next(block for block in response.content if block.type == "tool_use")
print(tool_use.name, tool_use.id, tool_use.input)
```

The three printed values are the tool's name, the unique identifier of this call, and the structured arguments that the script passes to its calendar code.